Nested Anthropic SDK spans depend on two conditions. The SDK has to be called from inside one of your own OpenTelemetry spans, and the tracer provider (the object that creates spans and passes them to your exporter) has to be registered correctly. Go adds a rule for tools: spans that a tool creates sit under the SDK's tool span when you start them from the `ctx` that the tool runner passes to the tool.